Telling built-in RBAC (role-based access control) Roles from custom ones in the Anthropic Terraform provider should not be done by elimination. The documentation warns that more values of `type` may be added, so a role that is not `built_in` is not necessarily `custom`. Both `built_in` and `custom` are nested under the `source` attribute of each item in the `anthropic_rbac_roles` data source.

```hcl
data "anthropic_rbac_roles" "roles" {}

output "custom_by_id" {
  value = { for r in data.anthropic_rbac_roles.roles.items : r.id => r.source.custom }
}
```